An email arrives from a family office asking for a breakdown of what it is exposed to through a fund, with its own spreadsheet layout attached. The client service manager who receives it has two similar requests from other investors, each in a different format.

Anthropic's guide "The AI investment firm" covers these requests in its investor relations use cases. It names three kinds: exposure cuts, look-through data, and capital-account reports. When investors request any of them, Claude prepares them in the investor's template using systems of record. The format follows the requesting investor's template, and the data is drawn from systems of record. In the manager's case, the family office's breakdown would be prepared in the layout it attached, and the other two requests would each be prepared in the template of the investor who asked.